Every time a build goes red, a frontend developer on a travel-booking team leaves his editor to look up which test failed and whether it has been unreliable before. He wonders whether a tool exists for teams like his.

TestDino Plugins names this audience directly. Its README says it is for teams running Playwright, or other automated suites, who want their CI results, flaky-test history and manual test assets reachable from AI agents like Claude Code, Cursor and Codex, "without leaving the editor." His team qualifies whether its suite is Playwright or another automated one. The link runs through the TestDino MCP server, which connects the agent to the team's test data, so he can ask a question such as "List failed test cases from the latest run" in the agent's chat.